**Q: Connector tool grayed out for a Custom-role user on Claude Enterprise. Causes?**

A grayed-out tool means the member's effective ceiling, the stricter of the organization-wide tool policy and their highest role grant, is "Blocked." That happens in two ways. First, the highest grant across all of the member's custom roles is "Blocked," which blocks the tool even when the organization policy says "Always allow" or "Always ask." Because the most permissive grant applies across roles, this means none of their roles allows the tool. Second, the organization-wide tool policy under Organization settings > Connectors is "Blocked," in which case no role grant can unlock it, whatever level that grant is set to.